Verisk XactRestore, the Claude marketplace plugin that connects Claude to Verisk's XactRestore, includes five tools for jobs and projects. Three of them are job tools:

- `SearchRemodRestorationRoofingJobs`
- `GetRemodRestorationRoofingJobDetails`
- `GetRemodRestorationRoofingOptionDetails`

The other two are project tools:

- `SearchRemodRestorationProjects`
- `CreateRemodRestorationProject`

These five are part of the 18 tools that the plugin offers for natural-language estimating.